**Images inside `tool_result`**

Returning a generated or fetched image inside the `tool_result` of the tool that produced it is the second-best way to manage images on preserved-thinking models such as Claude Fable 5.2, after downscaling before the first send. Those models check `thinking` blocks against earlier messages, so client-side removal breaks reasoning. The Claude API's server-side context editing can clear old tool results with no client edit. An image in a plain user turn has no server-side pruning at all.